An owner who types "I want these numbers on a schedule," "set this up to come every Monday," "run my report pack" or "send me the usual report" is making the kind of request that one skill in Anthropic's Small Business plugin is written for, as is anyone asking for weekly or monthly numbers. One connected data source is enough to run it, and an uploaded XLSX or CSV can stand in completely. The skill is `report-pack`.